**Size-based chunking**

Size-based chunking divides a document into chunks of approximately equal character or word count for use in a RAG (Retrieval Augmented Generation) pipeline, such as one built with Claude on Google Cloud's Vertex AI. It is the most straightforward approach, easy to implement and reliable across different document types. Its downsides are clear: words get cut off mid-sentence, and chunks lose important context. A chunk may, for example, lack the section header that explains what its content is about.